**Connecting a notebook tool for data analysis**

Someone who wants a notebook tool connected to Anthropic's Data Analyst plugin will find Hex as the included MCP server. Jupyter, Deepnote and Observable are named as other options, separate from the included server. All four products belong to the plugin's notebook category, and the plugin's files refer to the connected one through the placeholder `~~notebook`. The Data Analyst plugin is published in the GitHub repository anthropics/knowledge-work-plugins.